**Which behavior flags can an MCP tool carry?**

Tomasz is writing a form for his team's internal dashboard, where colleagues register tools for a Model Context Protocol (MCP) server. He wants one input for every standard label that describes a tool's behavior, and he needs to know which ones are required.

The interface he should model is `ToolAnnotations`, the object in a tool's `annotations` field. In MCP specification version 2026-07-28 it has five properties, one string and four booleans, and none is required:

```ts
interface ToolAnnotations {
  title?: string;
  readOnlyHint?: boolean;
  destructiveHint?: boolean;
  idempotentHint?: boolean;
  openWorldHint?: boolean;
}
```

His form therefore needs one optional text box for `title` and four optional true-or-false inputs for `readOnlyHint`, `destructiveHint`, `idempotentHint` and `openWorldHint`. All five are hints to clients and are not guaranteed to describe the tool's behavior faithfully.